# Briefing: Tomas Reimers on Code Review and the Future of Programming

Tomas Reimers is a co-founder of Graphite, an end-to-end developer platform that uses Claude to power Graphite Reviewer, an AI tool that finds bugs in pull requests (proposed code changes) and suggests fixes. His remarks below appear in Anthropic's customer case study on the company.

**On the state of tooling.** "The open secret in dev tools is that almost every company builds tooling on top of GitHub to improve it for teams," Reimers said. The case study places this remark within its account of code review as a critical bottleneck. Google, Facebook and similar big tech companies manage the process with sophisticated internal tools, while most teams struggle with basic GitHub workflows, and developers without proper tools wait hours or days for feedback.

**On early AI review.** Repeated requests from development teams led Graphite to explore AI-powered review in early 2023. By Reimers's account, the models in those experiments hallucinated and confidently claimed problems that didn't exist, and people were frustrated when the bot made specific statements that were wrong.

**On the next decade.** Reimers offered a prediction on the company's behalf: "Our belief here at Graphite is 10 years from now, individuals aren't going to write software. LLMs will write the majority of the code, and they'll be guided by or collaborate with humans who connect their product to the outside world." LLMs are large language models. The statement is Graphite's forecast, not a measured result.